**Q: Can I point the Anthropic Java SDK at an image or PDF by its web address? And since when?**

Yes. The Anthropic Java SDK added URL source blocks for images and PDFs in version 0.5.0, released on 2025-02-27. A URL source block identifies an image or a PDF by its URL. If your project is on 0.4.0 or earlier, it predates this feature and needs an upgrade to get it. Version 0.5.0 also made one client convenience change: it allowed omitting the params object when no params are required. That shortcut applies only where nothing is required, so it does not cover calls that have required params.